Display-only widgets are one of the template shapes in `widget-templates.md`, a reference file of the `build-mcp-app` skill in the mcp-server-dev plugin of anthropics/claude-plugins-official. An MCP app widget is an HTML interface that an MCP server has rendered inline in chat. The display-only kind, such as a chart or a preview, renders its content and stays on screen. It never calls `sendMessage`, the `App` method that the picker and confirm templates use to post a user message back into the conversation.